**Values accepted by `_SUPPORTED_CAPABILITIES` in Claude Code**

A `_SUPPORTED_CAPABILITIES` variable for a pinned model, such as `ANTHROPIC_DEFAULT_OPUS_MODEL_SUPPORTED_CAPABILITIES`, takes a comma-separated list of these values:

- `effort` enables effort levels and the `/effort` command.
- `xhigh_effort` enables the `xhigh` effort level.
- `max_effort` enables the `max` effort level.
- `thinking` enables extended thinking.
- `adaptive_thinking` enables adaptive reasoning, which allocates thinking dynamically by task complexity.
- `interleaved_thinking` enables thinking between tool calls.

Claude Code disables whichever capabilities the list leaves out.